How does a coordinator agent decide which subagent gets a piece of work? In Claude Managed Agents multiagent sessions (beta), it reads each entry on its roster of available agents and chooses from that entry's `name` and `description`. Those two fields should therefore address the coordinator, covering the agent's strengths and the inputs to give it. A Python SDK example:

```python
reviewer = client.beta.agents.create(
    name="Concurrency reviewer",
    description="Read-only reviewer for race conditions, deadlocks, lost updates, and retry/idempotency bugs. Give it the changed file paths and the invariants that must hold.",
    model="claude-sonnet-5-6",
)
```